Forcing the model to call a tool isn't available on Claude Sonnet 5.6. If existing Messages API code does so by choosing `any` or `tool`, the call can fail with a 400 error once the model ID becomes `claude-sonnet-5-6`. That code has to adopt an alternative to forced tool use. The setting in question is tool choice, and for this model it must be either `auto` or `none`.